**When inline tool definitions and tool runner compaction came to PHP**

Inline tool definitions and pinning of MCP (Model Context Protocol) tool lists (beta) became usable from PHP on 2026-09-22. Two changes to the library itself accompanied them. Discriminated union types gained a static constructor named `with()`, and the tool runner gained a method named `compactBeforeNextTurn()`. The Anthropic PHP SDK released all four items in version 0.51.0.